Kwame runs a two-van moving company and keeps his books in QuickBooks, which he hasn't linked to Claude. He wants last month reconciled and asks which file he should download.

He needs two. When QuickBooks is not connected, the month-end-prep skill in Anthropic's Small Business plugin tells Claude to ask for two separate exports by name:

1. The Profit & Loss report.
2. The Transaction Detail by Account report.

One file will not carry both. The skill warns that asking for "a QB export" gets only one of them and forces a second round trip. Naming both reports up front lets Kwame download them in one sitting, so Claude receives the month's profit and loss figures and the transaction detail together.